**Bringing a new person into an Anthropic organization**

Onboarding automation often has to add a new hire to the company's Anthropic organization. The Claude Admin API handles this with an invite, which pairs an email address with a role. Using the Python SDK, an invite for a developer is created as follows:

```python
client.beta.organization.invites.create(email="user@example.com", role="developer")
```

Both values are keyword arguments, `email` and `role`. The resource to reach for is `invites`, found under `client.beta.organization` in SDK releases dated August 26, 2026 or later.